A toy maker's internal console needs two buttons for Claude Enterprise projects in the new projects experience: one to drop a single superseded concept sketch, and one to scrap a whole abandoned toy line.

Each maps to a Compliance API endpoint that requires `delete:compliance_user_data`. For the sketch, use Delete file with the attachment's current ID. Every save gives the file a new ID, so read it fresh from List project attachments, and export the file first if anyone needs it. For the toy line, use Delete project, which takes the remote sessions, the attachments, and the memory Claude keeps for the project. Any running session stops.

After a successful call, the API no longer returns the deleted item, and the stored content is then erased. Some content can still remain, such as artifacts that the sessions published. Neither delete can be undone.